Which single item could move the closing date? A corporate development lead asks that question every week, and a long list of open tasks does not answer it.

The Mode 4 status report of the closing-checklist skill, part of Anthropic's claude-for-legal corporate-legal plugin, is laid out to answer it. Both sections for blocking items, "Blocking and at risk" and "Blocking, on track," use the same five-column table:

```markdown
| ID | Item | Due | Status | Days to due |
|---|---|---|---|---|
| [CP-XXX] | [item] | [date] | [status] | **[N]** |
```

The last column shows how many days remain before each item's due date. The report then ends with a line labeled **Critical path**, which names the item or items that push the close date if they slip. The lead can read that final line first and look up the named item's row for its status.